**`session.status_run_started` as a wake-up signal**

`session.status_run_started` is the Anthropic webhook event that the claude-quickstarts Daytona demo listens for. The demo treats it only as a wake-up signal. When a delivery arrives, the host app drains everything queued in the self-hosted environment, which acts as a work queue of managed-agent sessions. As a result, one delivery recovers any deliveries that were missed.